**`memory_versions.redact(version_id, memory_store_id=...)`: arguments and precondition**

`client.beta.memory_stores.memory_versions.redact()` in the Python SDK scrubs the content of one historical version in a Claude Managed Agents memory store (beta). It takes the version's ID and the ID of the store:

```python
client.beta.memory_stores.memory_versions.redact(
    version_id,
    memory_store_id=store.id,
)
```

Its intended uses are removing leaked secrets or PII and fulfilling user deletion requests. The target can't be the current head (latest version) of a live memory. In that case, write a new version or delete the memory, and redact the old version afterward.